Users of a sermon-and-speech drafting tool, resold through speaking agencies, pick a model from a dropdown. The backend runs on Amazon Bedrock, and Chiara is about to attach the agency's identifier to every request regardless of the selection. Claude Opus 4.1 is one of the choices.

The identifier is a user profile ID, which attributes a request to an end customer. On Amazon Bedrock, every model accepts it except Claude Opus 4.1, and a Claude Opus 4.1 request that carries the ID can fail with a `400`.

Chiara adds one condition: when the selected model is Claude Opus 4.1, `user_profile_id` is left out of the request body; for any other model, it is included. The consequence is that Claude Opus 4.1 drafts aren't attributed to an agency, because a request without the ID isn't attributed to any end customer.